To preserve every post made in Slack, a Claude Enterprise organization should retain its own Slack history. Some posts are never received by Claude, which means an export of session transcripts can have gaps compared with what was posted in Slack. This limit applies to Claude Tag sessions returned by the remote session endpoints of the Compliance API.